An airline keeps pilots, cabin crew, ground staff and its cargo subsidiary in different Slack workspaces under one company-wide Slack plan. A developer modeling this in a configuration tool looks for a parent object to fetch and wonders which workspaces are hers to manage.

That arrangement is a Slack Enterprise Grid, which groups several workspaces under one company. The Claude Tag API (beta, Claude Enterprise organizations only) has no resource for the Grid and gives it no ID, so the tool should model workspaces and channels.

Ownership follows the connection that an organization owner makes in claude.ai. While the airline's organization has an active connection to the Grid, it also owns every workspace in the Grid that no other organization has connected. If the cargo subsidiary's separate organization connected its own workspace, that one is excluded. Once a Grid-owned workspace is set up, the API treats it like any other.